Tool output in a Claude Managed Agents session (beta, Claude API) is not limited to text. A result can hold four kinds of block: text, image, document and search result. These blocks arrive in an optional array called `content`, next to an optional flag called `is_error` whose value is a boolean or null. The same pair of fields appears on `agent.tool_result` events, which cover agent tools, and on `agent.mcp_tool_result` events, which cover tools provided by an MCP server.